**Our backend has no long-lived process listening to sessions. Can the platform tell us when an agent needs input?**

Subscribe to webhooks. Claude Managed Agents (beta) can send your application a notification when a session pauses for input, as an alternative to receiving events from the session event stream.

One such pause is a tool call awaiting approval under the `always_ask` permission policy, or under `auto` when the server reaches no determination. The notification does not resolve the call. Your application still sends a `user.tool_confirmation` event with the tool-use event's ID in `tool_use_id` and `result` set to `"allow"` or `"deny"`. With async tools, the agent's other work can continue while a call waits, so answer that call when its tool-use event arrives.